**Where to look up a given kind of MCP client**

Someone checking extension support for a chat assistant, IDE or coding agent should look under host applications, the category for apps where people use Model Context Protocol (MCP) servers directly. Postman, MCPJam, MCP Inspector and the mcpc MCP CLI appear under developer tools, which serve to build, test and debug servers. A library for writing your own client or agent is listed under frameworks and SDKs. These headings are among the categories that organize the community-maintained Extension Support Matrix.